The Claude Tag reply reminder is a hook that the control plane supplies to a Claude Code self-hosted runner. If Claude Tag sometimes doesn't post its reply in Slack, confirm two prerequisites. The runner must be v2.1.229 or later, because older runners ignore supplied hooks. Python must also work inside the runner image, because the hooks run `python3`.

```bash
claude --version
python3 --version
```

Settings files that turn hooks off are a further cause to rule out. Self-hosted environments are in public beta on Team and Enterprise plans.